A report request is a `user.message` that asks the agent to say how its work is going. In a Claude Managed Agents session with async tools (beta, header `managed-agents-2026-04-01`), sending one makes a report more likely while scripts are open, without guaranteeing it. The request is useful because text that the agent writes in the same response as a script or a wait might have no `agent.message` event.